Client-side fallback is SDK middleware, meaning code that runs around each request, and it retries a refused Claude request on the next model you list. The feature is in beta and covers select models. The Messages API is the only API that supports it, and the middleware handles calls to the SDK's beta Messages methods, such as `client.beta.messages.create` in Python. Managed Agents doesn't offer it.